**Q: I've been budgeting Kling 3 Pro clips in QuickDesign by pricing one duration and scaling it up for the rest. Is that safe, and how long can clips run?**

Scaling from one price isn't how the QuickDesign skill says to do it. Kling 3 Pro uses a cost type called `duration_lookup`, which means each duration has its own discrete cost, and the skill says to check that cost before submitting a job. The supported duration grid runs from 3 to 15 seconds as a per-second lookup. In the `@quickdesign/cli` tool, the check takes this form, with `<n>` replaced by the clip length in seconds:

```bash
quickdesign cost kling-3-pro -d <n>
```

For a 5-second clip, the command is `quickdesign cost kling-3-pro -d 5`.